An admin dashboard at an architecture firm shows "nothing configured" for the baseline Claude Code settings, yet Lucía remembers a colleague setting them up in spring. The dashboard prints that label whenever the settings value comes back empty.

In the response of `GET /v1/organizations/claude_code/managed_settings/rbac_group_default`, a `null` in `settings` has two meanings, and `updated_at` separates them, since it is `null` only when no default settings are set.

- `settings` and `updated_at` both `null`: no default Claude Code managed settings are set.
- `settings` is `null` and `updated_at` holds a timestamp: the stored document can no longer be read.

In the second case, `settings` stays `null` until the document is replaced. Lucía's dashboard should check `updated_at` and show a different message for each case. The endpoint is part of the Claude Code Managed Settings API, in beta for Claude Enterprise organizations only.